"My release helper can't run any shell commands now, and I only meant to stop it from pushing," a mobile developer complains. Her helper is a Claude Code custom subagent, a specialized assistant configured through YAML frontmatter, and its file contains this:

```yaml
---
name: release-helper
description: Prepares release notes and version bumps
disallowedTools: Bash(git push *)
---
```

The `disallowedTools` field names tools to deny. Claude Code removes them from the subagent's tool list, whether that list was inherited or set with `tools`. The format is the same as for `tools`: a comma-separated string or a YAML list. It works on whole tools, though. An entry with a specifier in parentheses, such as `Bash(git push *)`, still removes all of Bash rather than only the matching commands. A plain entry like `disallowedTools: Edit, Write` shows the intended use.